**Where a resource URI appears in MCP request headers**

When a client reads `file:///projects/myapp/config.json` from a server over Model Context Protocol (MCP) Streamable HTTP, revision 2026-07-28, an intermediary such as a gateway can see which resource is wanted without parsing the JSON-RPC body. The URI from `params.uri` is copied into the same header that holds the tool name on a `tools/call` request, so despite its name, the header for a resource URI is `Mcp-Name`. The pair of mirrored headers for this `resources/read` request is:

```http
Mcp-Method: resources/read
Mcp-Name: file:///projects/myapp/config.json
```